**When the description is clear but the input format is fussy**

Imagine a scheduling tool in a Claude API request whose input nests attendee objects and expects times in an exact format. The first job is still a clear, thorough description, since that matters most. After that, concrete samples of valid input can show Claude how to use the tool. Complex inputs, nested objects and format-sensitive parameters are the cases where this is worth considering. The samples are validated against the tool's `input_schema` and go in the optional `input_examples` field.